A customer success director has four response templates, last edited four months, ten months, eighteen months and three years ago. She wants to know how their ages will affect their standing as evidence of how the company speaks now.

In Tribe AI's Brand Voice plugin for Claude Cowork, the discover-brand source ranking scores age through its recency factor, which carries 30% of the weight, the largest share. The reasoning is that more recent sources are more likely to reflect the current brand voice. A document updated within the last 6 months scores 1.0, within the last year 0.7, within the last 2 years 0.4, and one older than 2 years 0.1. Her four templates would score 1.0, 0.7, 0.4 and 0.1 on this factor. Separate hard cutoffs on age also decide what gets fully retrieved.